Text scrubbed from a Claude conversation's messages may survive inside thinking blocks, which a developer can neither read nor edit. So once a secret, personal data or injected text is removed, all `thinking` and `redacted_thinking` blocks following its first appearance must be deleted too. If it sat in `system` or `tools`, none of these blocks may stay. The setting that cannot replace this deletion, because stored history would still hold the blocks, is `prefix_mismatch_behavior: "drop_block"`.